When is a speed idea truly dead? The developer of a song-lyric brainstorming tool on the Claude API has been discarding ideas by feel, and teammates keep proposing them again.

A measured latency search gives firm grounds. After one measurement against the baseline (the current setup), a change is marked "dropped" in any of these cases:

- It fails the quality bar by more than the noise.
- It fails the limit on the second wait, a second timing the team capped, by more than the noise.
- It made what it targets measurably worse.

Quality within the noise of the bar isn't a drop. That change is "can't tell", and it stays in play where its point estimate is favorable. All three statuses, "kept", "can't tell" and "dropped", carry a one-line reason, which gives teammates a written answer.